`ListAgents`, `GetAgent`, `ListSessions` and `GetSession` are read actions for Claude Managed Agents in the `aws-external-anthropic` IAM namespace of Claude Platform on AWS. The two `List` actions authorize the collection routes `GET /v1/agents` and `GET /v1/sessions`. `GetSession` authorizes `GET /v1/sessions/{id}`. `GetAgent` authorizes `GET /v1/agents/{id}` and also the version list at `GET /v1/agents/{id}/versions`. CloudTrail puts all four in its Data event class, the one for high-volume, data-plane operations.